**Admin controls and the interactive connectors update**

The update that lets interactive connectors open the whole tool in Claude, beside the conversation or in full screen, left admin controls over connectors as they were. Anthropic's Claude changelog states: "Admins can restrict a connector's tools the same way they do today." The existing method of restricting tools therefore still applies after the update.